"Real world prompting" is one of the educational courses kept in Anthropic's GitHub repository anthropics/courses. It runs to five lessons, and its subject is how to incorporate key prompting techniques into complex, real world prompts. The repository holds five courses in total, and Anthropic's suggested order places "Real world prompting" third, after "Anthropic API fundamentals" and the "Prompt engineering interactive tutorial". Its README is found at `real_world_prompting/README.md`.